After three weeks away, the office manager of a landscaping firm returns to a process-improvement effort and cannot remember where it stood. He is also unsure what the tool his firm added is able to do. That tool is FDE App, a plugin in the Claude marketplace described as a Forward Deployed Engineer in the user's own Claude or Codex.

His questions belong to the plugin's "help" component. According to the listing, help covers three things: what FDE App can do, how to do something with it, and what to do next for this company. It works from what the library holds, meaning the company's saved material, and from the follow-ups due. The listing says to use it when the user asks for help, so the manager can ask what to do next and get an answer based on his firm's own library and due follow-ups.